Suppose Claude's `assistant` turn has paused, ending in a server tool result, and the application wants to add or withdraw a tool at that moment. The change has to wait until the turn has been resumed, and it then goes in the following `system` message. A plain instruction made of `text` blocks need not wait, since the Messages API allows it right after the pause. The restriction falls only on `tool_addition` and `tool_removal`, the blocks behind mid-conversation tool changes, which are in beta on select Claude models.